# Choosing where to host a Managed Agents sandbox worker

A self-hosted sandbox in Claude Managed Agents moves the agent's tool execution onto infrastructure you control, while Anthropic keeps running the agent. The piece you operate is the environment worker, a process that claims queued sessions, runs the tool calls Claude requests, and posts the results back. The feature is in beta. This guide covers where that worker can live.

**Your team runs Kubernetes.** Use the Helm chart for running sandboxes on Kubernetes.

**You already use a sandbox provider.** Check whether it publishes its own guide for Claude Managed Agents. These do:

- AWS Lambda MicroVMs
- Blaxel
- Cloudflare
- Daytona
- E2B
- Fly.io
- GKE Agent Sandbox
- Modal
- Namespace
- Superserve
- Vercel

**Your platform is missing from that list.** You can still self-host there. A worker can be built on any sandboxing platform, and the list only names providers that wrote instructions for their own products.

**You reach Managed Agents through Claude Models on Google Cloud (Anthropic managed).** Here the worker software itself is yours to write. Instead of running a prebuilt worker, you implement one that calls the Environments Work endpoints.

Picking a host is separate from picking how workers start. One pattern is an always-on worker. The other is to trigger workers from webhooks. A team on Modal, for instance, would read Modal's guide for the platform steps and also settle which of these two patterns its deployment follows.